To diagnose why an MCP server failed to connect for an Office agent user signed in with a Claude account, start with the serialized names, tool counts and error messages in `mcp.servers`, which counts as user-generated [content]. Compare `mcp.configured_count` with `mcp.connected_count` and `mcp.failed_count`. The registry fetch reports its duration in `mcp.fetch_duration_ms`, its HTTP code in `mcp.fetch_http_status`, and an outcome of `success`, `error`, `timeout`, `no_auth` or `not_attempted` in `mcp.fetch_status`. Bedrock, Vertex AI and gateway deployments omit this data. Your custom OpenTelemetry collector receives it on the root span, `agent.query`.